A maintainer wants an agent in an OpenShell sandbox to update files in one GitHub repository with `gh`, but the sandbox blocks the call. The agent requests access by submitting a proposal with `POST /v1/proposals` on the sandbox-local policy API at `http://policy.local`. The body takes an `intent_summary` and one or more `addRule` operations, and each `addRule` carries a complete narrow `NetworkPolicyRule`. NVIDIA's OpenShell Policy Advisor guide (v0.1.2) gives this example, which allows one method, one path pattern and one binary:

```json
{
  "intent_summary": "Allow gh to update repository contents in NVIDIA/OpenShell only.",
  "operations": [
    {
      "addRule": {
        "ruleName": "github_api_repo_contents_write",
        "rule": {
          "name": "github_api_repo_contents_write",
          "endpoints": [
            {
              "host": "api.github.com",
              "port": 443,
              "protocol": "rest",
              "enforcement": "enforce",
              "rules": [
                {
                  "allow": {
                    "method": "PUT",
                    "path": "/repos/NVIDIA/OpenShell/contents/**"
                  }
                }
              ]
            }
          ],
          "binaries": [
            {
              "path": "/usr/bin/gh"
            }
          ]
        }
      }
    }
  ]
}
```

The `intent_summary` states the purpose in one sentence, and the rule itself names the host, port, method, path and binary.